**Keycloak is a mature authorization server, so surely it validates every field in the grants that our self-hosted Claude Managed Agents deployment signs. Why all the extra setup?**

It leaves three fields unchecked in those workload authorization grants: `typ`, `agent_id`, and `resource`. The realm configuration stands in for each one. Requiring the `platform` claim, which only grants carry, replaces the `typ` check. A separate Keycloak user for every agent and subagent replaces the `agent_id` check. A realm limited to one deployment's agents and one MCP server with one tenant replaces the `resource` check. Skip none of the setup steps. Before the realm goes into use, run the tests for accepting grants, and include the deployment operator's tests in that run.